**The display name determines the mount directory**

A memory store's display name is the basis for its directory in a Claude Managed Agents sandbox. The name is lowercased, and every run of non-alphanumeric characters collapses to one hyphen, which places "Demo Memory" at `/mnt/memory/demo-memory/`. Avoid reproducing that slug in your own code. The session's memory-store resource returns the exact location in `mount_path`, called `mountPath` in Java and PHP and `MountPath` in C# and Go. Memory stores are in beta; on Amazon Bedrock, agents use service-run memory tools instead of a mounted directory.